Owen consults for four companies, and each reaches Claude a different way: one on a paid plan, one through Amazon, one through Google, one through Microsoft. He scans their code, with permission, from a Linux terminal and needs to state where the code is sent each time.

The Claude Security plugin's `claude-security` command takes a `--provider` flag for any scan in its sandbox. The value names the provider that receives the code:

| Value | Provider |
| :- | :- |
| `anthropic` | Paid plan or Anthropic API |
| `bedrock` | Amazon Bedrock |
| `vertex` | Google Cloud's Agent Platform, formerly Vertex AI |
| `foundry` | Microsoft Foundry |

In the Microsoft client's repository, Owen runs:

```bash
claude-security --provider foundry
```

For the Google client he swaps in `vertex`.